Inline key descriptions let a prompt alone define the JSON that Claude returns. Each key is followed by a short note in parentheses:

```text
Analyze this feedback and output in JSON format with keys: "sentiment" (positive/negative/neutral), "key_issues" (list), and "action_items" (list of dicts with "team" and "task").
```

The note on `"sentiment"` enumerates the allowed values, the note on `"key_issues"` marks a list, and the note on `"action_items"` names the keys of the nested objects. If the JSON has to follow a schema and no further flexibility is needed, use Claude Platform's structured outputs feature instead.